**My notes say to run /aso-analysis in the AppFollow AI Toolkit plugin. That's just the old name for /keyword-tracking, right?**

Right. In the AppFollow AI Toolkit plugin for Claude, /aso-analysis was renamed to /keyword-tracking, the command that tracks an app's keywords over time. The old name is still listed as an alias, but that alias will be removed in a later release, so notes that mention it should switch to /keyword-tracking. Take care not to confuse it with /aso-audit, which is a separate command that runs a read-only audit of one app.